**Scheduled task runs in the Claude Compliance API**

The Compliance API gives Claude Enterprise organizations access to session transcripts. A session is a single conversation with Claude, and its transcript is the sequence of user prompts, assistant responses, and tool calls and results in that conversation. Sessions that run in the cloud in Anthropic-managed environments are served by the remote session endpoints, one of which is the remote session list. These endpoints are called with a Compliance Access Key that has the `read:compliance_user_data` scope, and coverage of some products is in beta.

Scheduled tasks appear in that list unevenly, and the deciding factor is the product that owns the task. Cloud runs of Cowork scheduled tasks are returned. This coverage extends to tasks that users create in the unified Claude experience.

Claude Code cloud scheduled tasks are treated differently: the remote session list omits most of their runs. The omission has an exception. When a run of such a task belongs to a project in the new projects experience, the list can return it.

The API exposes the runs and leaves out the tasks themselves. A run starts a session, and a listed session has a transcript to retrieve. The task that triggered the run has no endpoint of its own, because nothing in the Compliance API lists, retrieves, or deletes scheduled tasks. An integration can therefore read what happened in a Cowork task's cloud runs, but it cannot ask for an inventory of the tasks that an organization's users have set up.